**Comparison: the two finding classes of the Configuration Interaction Audit**

The Configuration Interaction Audit, stage 3 of the attack-surface-analysis skill in the Claude Security plugin for Claude Code, sorts its findings into two classes.

| | Implicit disabling combinations | Inconsistent combinations |
|---|---|---|
| The assignment | Two or more options are set, and none is a self-describing disable switch for the affected feature. | The program accepts it without error, warning or documented description, although the code requires it excluded. |
| First possible outcome | A security-relevant feature does not run. | One enabled feature is made unusable while its code stays reachable. |
| Second possible outcome | The feature runs vacuously: the check executes but is made trivially true. | Attack surface that the combination implies is off remains reachable. |
| Third possible outcome | The feature is bypassed by an alternate path. | Two mutually exclusive features leave an undefined winner. |

The first class carries a size condition. A finding needs a minimal disabling set of size two or more, which means that no single option's value produces the effect alone. If one undocumented option turns out to disable a feature by itself, it lies outside the audit's scope, and Claude flags it to the user as a byproduct.

One exclusion applies to both classes. A combination whose joint effect the developer anticipated is not a finding, whatever that effect is. Any of three signs shows anticipation: configuration validation rejects the combination, the program warns about it at startup, or the documentation describes the joint effect. Claude records such a combination as known and moves on. Known combinations prove coverage, but they do not appear among the findings.